An independent financial planner named Tomás has a busy week ahead: he needs to read up on a market question, compare several funds, consider some nontraditional investments for one client, and prepare for three client meetings. He wonders whether any connections built for Claude touch these kinds of work.

The Claude for Financial Advisors plugin includes eleven partner connectors, which are also listed in the connector directory. Anthropic's changelog says they cover areas such as research, fund data, alternatives, planning, and meeting context.

Those areas line up with much of his list. His market reading falls under research, his fund comparison under fund data, the nontraditional investments under alternatives, and his meeting preparation under meeting context, while planning matches his everyday work. The changelog introduces the five areas with "such as," so they are examples of what the eleven connectors cover.